Rebuilding the assistant turn from only its `text` and `tool_use` blocks leaves something out of a multi-step tool conversation. On supported models such as Claude Sonnet 5.5, a response can include a thinking block with a short note ahead of the tool call, and Claude recovers its complete note on the following request from that block. So keep the response whole when extending `messages`, as in this Python SDK snippet:

```python
assistant_turn = {"role": "assistant", "content": response.content}
messages.append(assistant_turn)
```

The blocks preserved this way include progress updates, whose display setting is in beta on the Messages API.